**First time tracing Claude calls through Bedrock**

*I'm fairly new to observability. Our Claude traffic goes through Amazon Bedrock, and one older service uses the bedrock-runtime flavor. What can I actually trace with OpenTelemetry there?*

Messages API requests, on any model. OpenTelemetry is a vendor-neutral standard in which a trace records one request through your system and a span records one step of it. On Amazon Bedrock and on Amazon Bedrock (bedrock-runtime) alike, tracing is available for the Messages API with all models, so both of your services qualify. No other API is listed with OpenTelemetry support on either of them, and that includes Managed Agents. Among the AWS options, Claude Platform on AWS is the one where Managed Agents tracing is listed.